Holding an administrative role seldom shields a Claude Enterprise member from being signed out. Owners, `membership_admin` members, and people whose custom roles can manage owners are all eligible, as is a member who is primary owner of some other organization, since just the local role matters. The single exception is this organization's own primary owner. On the Members page, owners and the primary owner use **Sign out everywhere** for this. Through the beta Admin API request `POST /v1/organizations/users/{user_id}/sign_out`, it takes a key with the `write:members` scope.